**Q: I assumed only real events are signed in MCP webhook delivery, so I skip signature checks on `gap` and `terminated` messages. Is that right?**

No. Under the MCP Events extension (SEP-3415, 2026-10-05), control envelopes (webhook bodies with a top-level `type` of `gap`, `terminated` or `verification`) are signed and carry the same headers as event deliveries. That means the Standard Webhooks headers (`webhook-id`, `webhook-timestamp` and `webhook-signature`) plus `X-MCP-Subscription-Id`, which holds the subscription `id`. Verify the signature before you act on an envelope, as you would for an event.

The `webhook-id` of a control envelope is a per-message identifier of the form `msg_<type>_<random>`. It lets your receiver recognize a retried envelope and discard the duplicate.